**A test plugin and a link that do nothing**

Rosa is building a plugin and tries to load it into Claude Code from her terminal with a command-line flag, which is refused. A colleague made links on the team wiki meant to open Claude Code with a prompt ready, and they do not work either.

Both are governed by Claude for Government settings in the **Claude Code** category of the **Config** page, and both default to **Blocked**. **Sideloaded plugins**, which applies only to the Claude Code command-line tool, controls whether members can load plugins, agents, or connector files with a command-line flag. **Opening from the browser** controls whether Claude Code sets itself up to open from links in web pages and editors, with a prompt filled in. An administrator changes each one separately. During early access, the category appears once the agency has access.